A build engineer named Kwame is writing a shell script to package his team's fork of the Claude Agent SDK for Python. His draft has separate steps to fetch the command-line tool, place it in the package, build the archives and validate the result, and he keeps getting the order wrong.

The project's own `scripts/build_wheel.py` already covers that sequence. After `pip install build twine`, running `python scripts/build_wheel.py` does four things in order:

1. It downloads the Claude Code CLI for the platform it is running on.
2. It bundles that CLI in the wheel, the installable package file.
3. It builds both the wheel and a source distribution.
4. It checks the package with twine.

Kwame can drop his draft and call the script instead. The CLI that it downloads is the one for his own platform.